**Async tools: take a risky step's values from application records**

Async tools on the Claude Messages API deliver slow tool results late, which raises the chance of fake text passing as a result. For a risky step, values such as a payee, address, or URL should come from the application's own records, never straight from Claude's call. The tool can take an ID and look the value up, or check the value against a list that the application keeps. In this Python sketch, `payees` is the application's own table:

```python
def payee_for(payee_id, payees):
    return payees.get(payee_id)  # None if the ID is unknown
```